**Does an async call's result still land if the compaction block is empty?**

I keep the pre-compaction messages because an async tool call was running when threshold compaction (Claude API, beta header `compact-2026-01-12`) fired. Sometimes the `compaction` block has a summary and sometimes it doesn't. Does that change anything?

*Answer:* For the call itself, no. With the original messages kept ahead of the block, the call accepts its later `tool_result` blocks as usual in both cases, and Claude still receives the call and its latest result. Token counting is where the summary matters: if the block has one, only that call and that latest result, out of all the retained messages, count toward input tokens. The rest of the retained history isn't counted then.